**Q: My MCP tunnel routes point at Services inside a managed Kubernetes cluster. In-cluster addresses are all standard private IPs, so nothing extra to configure, correct?**

That isn't true everywhere. Some managed Kubernetes distributions allocate the Service CIDR, the address range used for Services, outside the standard private ranges.

This matters for upstream IP validation in MCP tunnels (research preview on Claude Platform). If your cluster is one of those and the entries under `gateway.config.routes` target in-cluster Services, add `gateway.config.upstream.allowed_ips` to the `values.yaml` of the Anthropic Helm chart. Look up your cluster's Service CIDR while you configure routes so you know whether the setting applies.